**I figure Zoom Rivet has nothing to offer Video SDK projects or software vendors with many tenants. True?**

No, the `rivet-sdk` skill in the partner-built Zoom plugin for Claude lists a Zoom Rivet scenario for each. For Video SDK, it describes a telemetry backend that uses the `videosdk` module's event stream together with its API surfaces. For vendors, it describes an ISV (independent software vendor) orchestration layer with tenant-aware token storage and per-module webhooks. Both are server-side builds. Embedding the Video SDK client runtime is a different need, which the skill tells Claude to route to the `video-sdk` skill.